**Q: Okay, my C# app dropped off mid-turn, came back, and the Managed Agents session is neither terminated nor finished. Can I just go back to reading the new stream and let it tell me what's pending?**

No, because a stream only delivers events from after it opened, so tool calls issued during the gap are in the history. Read it with `(await client.Beta.Sessions.Events.List(session.ID)).Paginate()`, and use all of it to find the calls that still lack an answer. Answer those first.

During this pass, disregard any event that has no `ProcessedAt`, and leave it out of your record of handled events. After that, read the new stream and pass over every event ID you have already handled. One caution applies: a call whose result failed to send looks unanswered too, and it must not be started again.